Locating internal documents efficiently in a company's Google Drive can be written down as a procedure for Claude: start searches broad and then filter with folder context and keywords, target document owners, prioritize documents from the last 6 months for current strategy, and look for "source of truth" files marked `_FINAL` or `_APPROVED`. Paired with a map of top-level folders and the naming rules below, these instructions form the sample Skill for a made-up company in the research-agent example of Anthropic's "Skills explained" guide.

```markdown
**Naming conventions:**
- Format: `YYYY-MM-DD_DocumentName_vX`
- Final versions marked with `_FINAL`
- Drafts include `_DRAFT` or `_WIP`
```